**Q: My understanding is that Claude skills pay off most on standardized work, like our NDA reviews. Is that correct?**

That is correct. Anthropic's guide to Claude for the legal industry says skills are best used for work that follows a standard format. Skills are reusable, encoded workflows that teach Claude how to complete specific tasks in a repeatable way.

NDA (non-disclosure agreement) review is one of the guide's two examples: an NDA review skill captures the firm's playbook and fallback positions. The other is a citation skill, which enforces Bluebook or local format. The guide calls skills valuable in legal work, "where consistency, oversight and accuracy are not optional."